**The manager assumes screening was switched off**

During a network outage at a commercial bakery, a manager sees a large failure number in claude.ai and asks the developer to "turn the checks back on." The bakery uses Inference hooks on Claude Enterprise, which send prompts to its AI security server for allow or deny verdicts. A circuit breaker stops enforcement after sustained failures attributable to that server.

The number, **Failures per minute**, can't say whether that happened. It counts every failure, including network and DNS errors, and those never trip the breaker. Look at **Circuit breaker tripped** in the same health area: it shows when the breaker last tripped and can stay empty however high the failure figure climbs. Then open **Recent errors**. Entries of type `DlpWebhookTransportError` are connection failures, which the breaker doesn't count.